After switching on transcript reuse for the stronger model that guides a literature review agent, a developer checks the first consultation and sees zero cached tokens read. He wants to know how to tell whether the setting works.

The setting is `caching` on the definition of the advisor tool (beta) in the Messages API, where an executor model consults an advisor model. The advisor's prompt on the Nth call is the (N-1)th call's prompt with one more segment appended, so its prefix stays stable. With `caching` enabled, each advisor call writes a cache entry. The next call reads up to that point and pays only for the delta, meaning the newly added part.

He should look further along the conversation. In `usage.iterations`, `cache_read_input_tokens` becomes non-zero on the second and later iterations with `type: "advisor_message"`.